A build maintainer is designing an agent for a multi-stage job and keeps asking what it should do when things go wrong halfway: a stage breaks, something it needs is absent, or time runs out.

Plugin-dev, the toolkit for developing Claude Code plugins, answers all three in the Orchestration Agents template of its system prompt design guide. That template is for agents coordinating multiple tools or steps, and it ends with these edge cases, meaning unusual situations the prompt handles in advance:

```markdown
**Edge Cases:**
- Phase failure: Attempt retry, then report and stop
- Missing dependencies: Request from user
- Timeout: Report partial completion
```

So a failed phase gets a retry, and then the agent reports and stops. A missing dependency is requested from the user. A timeout produces a report of the part that was finished. The maintainer copies these lines into his prompt.